The `thinking` parameter of the Claude Messages API offers two mechanisms for thinking, a capability that can help Claude with very hard tasks.

- Adaptive thinking, `thinking: {"type": "adaptive"}`, leaves it to Claude to determine when to think and how much.
- Manual extended thinking, `thinking: {"type": "enabled", "budget_tokens": N}`, is the legacy mechanism, where `N` is a target number of thinking tokens.

The legacy form is limited by model generation. Claude 4.7 and later models do not support it and answer with a 400 error, so requests to those models use `type: adaptive`.